Switching a tenant-email drafting service to Claude Fable 5.2 looks like a small change, and the developer plans to copy over the old model's tuned setting for how hard it thinks. That setting came from tests run on the earlier model.

The first migration step is to reset that baseline. On Claude Fable 5.2, the `effort` level sets how much the model thinks, how many tool calls it makes, how long a turn takes, and how many tokens it uses. Set `effort` to `high` explicitly, even though `high` is already the default for Claude Fable 5.2 on the Claude API. Then run the service's evals, its own test cases, at `medium` and `xhigh` as well.

The rerun matters because effort levels rank the same way across Claude models, while the amount of thinking at each level can differ from one model to another.